New hires at a moving-company dispatch service keep asking how to prepare a terminal before running the Python script that connects the firm's Google Cloud bucket to Claude. The team lead decides to put the answer in the script's header comment.

The script uses the Admin API to set up customer-owned storage, which is how Enterprise Frontier Safeguards (EFS, in beta) keeps a workspace's Sealed Safety Data in your own cloud account. Preparation takes two lines:

```bash
export ANTHROPIC_AUTH_TOKEN="<your org:admin access token>"
unset ANTHROPIC_API_KEY
```

The first supplies an access token with the `org:admin` scope, from an account with the admin role. The second matters because the Anthropic Python SDK sends the API key when both variables are set. The same two steps apply to the other Anthropic SDKs and the `ant` CLI. Since the token is short-lived, a 401 error calls for a new one.